The file-size check in `verify_charts()`, the Task 4 quality check of the initiating-coverage skill (equity-research plugin, Anthropic's financial-services repository), looks at only the first 5 chart files. A chart saved at 300 DPI should be larger than 50 KB, so any sampled file below that size triggers a warning that it may be low resolution. The warning plays no part in the final pass/fail verdict. Here `chart_files` is the list of chart PNG names:

```python
small_files = []
for chart in chart_files[:5]:  # Sample first 5
    size = os.path.getsize(chart) / 1024
    if size < 50:
        small_files.append(chart)
```